An engineer building an event-venue scouting service gave the main agent a tool for spinning up assistants, expecting it to split work among them. The logs show that it nearly always does everything itself.

Anthropic saw the same behavior on the Claude API with Claude Opus 5.5 at `medium` effort. The team there was a lead agent that could start helper agents of the same model through a tool, with no limit on how many. Without the time sentence and elapsed-time clock, the lead started a helper in 5 of 300 attempts on the DRACO research benchmark, in 13 of 1,479 on Humanity's Last Exam, and in none of 280 on a physics set.

Those team results therefore mostly describe a lead working alone, with the team's own instructions and tools. The engineer shouldn't read them as evidence about many helpers working in parallel.